The harness reminder and the opening-and-recap prompt, two update techniques for Claude Fable 5.2, showed different costs in Anthropic's coding tests. The reminder is a turn-scoped system message (beta) appended after several silent tool-calling steps:

```text
The user hasn't heard from you in a while: say in a few words what you're doing, then continue.
```

It roughly halved the longest silent stretch, and tokens and time did not noticeably increase. The second technique is system prompt text asking for an opening line, brief updates and a closing recap. It raised output tokens per task by roughly 20 percent.